After Claude moves into a worktree in the middle of a Claude Code session, a style-check hook still executes the copy of its script in the directory where the session began. The reason is in the command, `${CLAUDE_PROJECT_DIR}/.claude/hooks/check-style.sh`: Claude Code leaves `${CLAUDE_PROJECT_DIR}` where it was when a worktree is entered mid-session. A hook that needs the worktree's location should read `cwd` from its input JSON instead of relying on this placeholder.